**`/.well-known/oauth-protected-resource` on a tunneled MCP server**

`/.well-known/oauth-protected-resource` is the document to inspect before adding a connector for an MCP server on a Claude Enterprise tunnel, when its authorization server has both a tunnel route and split metadata. The `authorization_servers` value there must list the hostname of the authorization server's route; otherwise sign-in can fail. When the hostname is present, the standard connector steps follow. When it is missing, edit the document as the procedure for publishing split metadata describes.